**Q: My handler uses `await` everywhere, so it's already dealing with Managed Agents tool calls concurrently, isn't it?**

Not if those awaits sit inside the `await foreach` that reads the stream. In C#, a loop like this over a Claude Managed Agents (beta) event stream answers one call at a time:

```csharp
await foreach (var e in stream.Enumerate())
{
    if (e.Value is BetaManagedAgentsAgentCustomToolUseEvent call && e.EvaluatedPermission?.Raw() == "allow")
        await Run(call); // Run is your function: it runs the tool and sends the result
}
```

The next event isn't read until `Run` returns. The same holds when the loop waits for someone to approve a call whose permission is `ask`. Move slow tools and approvals into their own tasks so that the loop continues reading events while they finish.